**Q: I've run paid search accounts for years. What hands-on optimization work does the Adspirer agent claim to take on?**

Its Claude marketplace listing names several tasks. On targeting, Adspirer handles keyword research and match types (the settings for how closely a search must match a keyword), and it harvests search terms that are converting. On waste, it prunes what drains budget, and the listing names negative keywords, ASINs (Amazon's product identifiers) and placements here. On spending, it manages bids and budget pacing, which is the rate at which a budget is spent over time, and it shifts money toward what converts. The listing also says the user sets the strategy and approves the moves.